**Q: My colleague says Google Analytics Skills by PaidSync.ai comes with six separate skills. Is she right, and what are they called?**

She is right. This Claude marketplace plugin for Google Analytics 4 (GA4) includes six skills:

- `ga4-key-events-check` checks that key events count real results.
- `ga4-paid-traffic-quality` finds paid traffic that GA4 shows as wasted.
- `ga4-property-audit` audits a GA4 property end to end.
- `ga4-results-recap` writes a plain recap for a week, month or quarter.
- `ga4-tracking-fix` fixes setup problems found in an audit, one approved change at a time.
- `ga4-traffic-drop-diagnosis` finds why sessions, users or key events dropped.

The plugin also bundles the Paidsync connector for working live.